A legal hold on named custodians (the users whose chats are held) calls for only those users' chats. A Claude Enterprise reviewer looks up their IDs with List organization users, then passes between 1 and 10 of them to the Compliance API's List chats endpoint. Pagination works in both directions, through `after_id` and `before_id`, but ordering is fixed to `created_at`, and requesting `order_by=updated_at` yields a 400 error. The filter is `user_ids[]`, added in cURL like this:

```bash
--data-urlencode "user_ids[]=user_01WxYzAbCdEfGhJkMnPqRsTu" \
--data-urlencode "created_at.gte=2025-06-01T00:00:00Z"
```